Treating every 429 from the Claude API as temporary is a mistake in retry code. One kind of 429 comes from a monthly spend cap, and that kind must be left out of retries. What remains eligible is a short list: too many requests (429 `rate_limit_error`), an Anthropic service issue (500 `api_error`), and a temporarily overloaded API (529 `overloaded_error`). Responses with 400, 401, 402, 403, 404 or 413 should not be sent again unchanged.